An Enterprise member working with Claude Code cloud sessions can add a secret to, or delete one from, a cloud environment that is their own. That ability replaced view-only access on October 31, 2026, when Claude Code 2.1.316 widened what Enterprise members may do with network secrets.